Claude Duet is listed on Anthropic's Claude download page, at claude.com/download, where it is described in one line: "A proactive AI agent for work." The description is Anthropic's own. It appears on the same page that presents the Claude desktop and mobile apps.